**Q: My subagent has `isolation` in its frontmatter, yet with agent teams on it launched as a teammate in my main working directory. Shouldn't the frontmatter have prevented that?**

No, the frontmatter value doesn't prevent it. In an interactive Claude Code session with agent teams enabled, a subagent that Claude spawns from the main conversation with a `name` parameter on the Agent tool call launches as a teammate instead of a subagent.

Only two things avoid this for a named call: the call is a fork, or `isolation` is passed on the call itself. With `isolation` set only in the subagent's frontmatter, it still becomes a teammate, and that teammate runs in the main session's working directory. Claude may add a `name` without asking you first.